**I saw the "Verified" label on the Convertfile plugin. That means Anthropic has confirmed who the developer is, right?**

Right. In the Claude marketplace, the Convertfile plugin shows Verified as its developer tier, and the listing explains the label in these words: "Verified plugins come from developers whose identity Anthropic has verified." The statement concerns the identity of the developer, which for Convertfile is listed as "system operator". Convertfile itself is the plugin that converts a picture, a sound or a text file and explains how a conversion goes in the Convertfile app.